**Writing a handler for repository edits on Claude Tag Bundles. What do I key on, and are there special cases?**

Key on `github_installation_permissions` in the `updated_fields` of the Activity Feed event `ccr_agent_proxy_profile_updated` (a proxy profile is a Bundle). Then loop over `github_access_changes`, which has one item per GitHub organization whose access changed.

Repositories that gained or lost write access are in `repos_added` and `repos_removed` by name, and in `repo_ids_added` and `repo_ids_removed` by GitHub ID.

The special case is adding or removing an `owner/*` entry. The item then lists no write access gains or losses, so read `access_mode` and `previous_access_mode`, where `all` means `owner/*`. A request that returned `503` can also record an empty list of repository changes. The Claude Tag API is in beta, for Claude Enterprise organizations only.